Between finding a tool and calling it, Claude needs the tool's complete definition. With the server-side tool search tool on Claude 4.5 and later models, the Claude API supplies that step automatically: each search match is turned into its full definition, and Claude then picks among the discovered tools and makes its calls. The search results that undergo this expansion are called `tool_reference` blocks.